**`stopDetails`, `StopDetails`, `stop_details` by SDK language**

`stop_details`, the message field checked for a pause in Claude Message Batch results under the Resumable Messages beta, has three spellings. Related fields change only in C# and Go.

| API name | Java, PHP | C#, Go |
| --- | --- | --- |
| `stop_details` | `stopDetails` | `StopDetails` |
| `resumption` | `resumption` | `Resumption` |
| `token` | `token` | `Token` |
| `content` | `content` | `Content` |

The `token` field holds the resumption token, and `content` holds the blocks that are sent back when the turn resumes.